**Running GPU and large jobs after leaving the standalone app**

Sending a GPU job or another large job to your cluster or lab machine from Claude Science (beta) in Claude requires connecting that machine anew, because the standalone app's connections stay behind. There are two routes: SSH, or HTTPS with remote control, which is the recommended one. Pro, Max and Ultra users can do this themselves. Team and Enterprise members can do it only where the feature is available and their admin permits it. The feature is called remote compute.